**My Claude skill has a long style guide, and pasting it all into `SKILL.md` makes the file huge. Where should it go?**

Put it in the skill's optional `references/` folder. That folder is meant for longer background documentation, and Claude reads a file there only when a step calls for it, which keeps the material from crowding `SKILL.md`. The part people forget is the pointer: mention the file by its path at the step where Claude needs it. A brand skill might keep its writing rules in `references/voice-and-tone.md` and include this step in `SKILL.md`:

```markdown
2. For wording, follow `references/voice-and-tone.md`.
```

The reference file itself can hold rules such as writing in the second person and preferring short sentences.